**The same task reports differently in a script**

Marcus tested a dependency audit by hand in his terminal and got one tidy summary. When he scripted it with `claude -p`, extra reports turned up in the main conversation after the audit seemed finished.

The difference lies in how Claude Code waits for nested subagents, meaning subagents spawned by another subagent. In an interactive terminal session, a subagent that launches background subagents by default waits for their results before it finishes, so only the top-level subagent's summary returns to the user. With `claude -p` and the Agent SDK, the spawning subagent waits only for a nested subagent running in the foreground. A background nested subagent that outlasts the subagent that spawned it reports to the main conversation. Marcus's script should allow for those later reports, since they are expected behavior in that mode.